**Google Vertex AI** is the label that Claude Code's login prompt still uses for Google Cloud's Agent Platform, which was formerly named Vertex AI. To reach it, start Claude Code:

```bash
claude
```

At the login prompt, select **3rd-party platform** and then **Google Vertex AI**, which begins the sign-in wizard for Agent Platform. A user who is already signed in to Claude Code opens the same menu by running `/login`.